**Arguments of `federation.rules.create()` in the Python SDK**

`client.beta.organization.federation.rules.create()` builds the link between an issuer's tokens and a service account for workload identity federation (WIF) in the Claude Admin API. `issuer_id` names the issuer, `match` says which tokens qualify, and `target` names the service account. `workspace_id`, `oauth_scope` and `token_lifetime_seconds` complete the rule. Below, `issuer` and `sa` are a previously created issuer and service account, and the `match` contents are elided.

```python
client.beta.organization.federation.rules.create(
    name="gha-deploy",
    issuer_id=issuer.id,
    match={...},
    target={"type": "service_account", "service_account_id": sa.id},
    workspace_id="wrkspc_...",
    oauth_scope="workspace:developer",
    token_lifetime_seconds=600,
)
```

Only an `org:admin` OAuth token authorizes the call, available in releases from August 26, 2026 on.